Priya is building a kiosk for a bakery. She wants the screen to react while Claude's reply is still arriving, and at the end she needs a typed `Order` object for the kitchen printer. Her workaround collects the text pieces by hand and tries to convert them afterwards.

The streaming helper in version 1 of the Anthropic Python SDK covers both needs. `client.messages.stream()` supports the same structured output types as `messages.parse()`, and it is the route to take instead of `messages.parse(stream=True)`, which never worked and was removed in the upgrade from `0.x`.

```python
with client.messages.stream(..., output_format=Order) as stream:
    for event in stream:
        ...
    order = stream.get_final_message().parsed_output
```

She updates the screen inside the loop, then reads the parsed object from `parsed_output` on the final message. In version 1, `output_format=` accepts only a type such as her `Order` class; a raw schema dict there raises a `TypeError`.